A bookstore chain's nightly job fetches Claude Enterprise settings for twelve linked organizations and saves the list of access keys from each response under that store group's name. The resulting report suggests that every group owns the same four keys.

The report misattributes them. In the Compliance API's effective organization settings response (`GET /v1/compliance/organizations/{org_uuid}/settings`), the `api_keys` array lists every Compliance Access Key configured for the parent organization. Querying a different linked organization returns the same array. The job can store the list once, filed under the parent, and keep only `settings` per organization.

One exception affects which credential the job uses. A key for one organization lists only that organization's keys. If the job ran with such a key, its `api_keys` output would not be the parent-wide list, so the report should record which kind of key made the call.